`client.Get` is one of the HTTP verb methods, along with `client.Post` and others, that the Anthropic Go SDK offers for undocumented endpoints. Requests made this way respect the `RequestOptions` set on the client, retries included. These methods exist because the SDK's types cover the documented Claude API, while the library remains usable for endpoints, parameters and response properties outside it.

```go
var params map[string]any
var result *http.Response
err := client.Post(context.Background(), "/unspecified", params, &result)
```